Plugin removal in Claude for Government affects new and open work differently. After an administrator removes a plugin and Claude Desktop syncs the organization's plugin list, a new chat, task, or Code session cannot use the plugin. For one that is already open, the member has to fully quit Claude Desktop and reopen it to stop the plugin. Claude Desktop versions earlier than 1.46388.1 are an exception, since they keep the plugin and its hooks until the member removes it.